**Work breakdown: adapting Claude for commerce by hand for a garden centre**

*Scope.* A garden centre wants a shopping agent, meaning an assistant that customers use inside its app. The team will fork Claude for commerce, an open-source reference blueprint on Claude that is neither hosted nor offered as a supported product. Of the two ways to build from it, letting the bundled Claude Code plugin generate the agent against your systems or adapting the reference manually, this team chose the manual route.

*Task 1: implement the backend interface.* This is the core of the job. The shopping agent reaches the shop's systems through a backend interface that the team writes over its own services. A merchant agent, if added later, has a separate interface of its own. The backend guide in the repository covers four topics to read first:

- identity and credentials
- ordered flows
- checkout hand-off
- products with options

The last one matters here, since planters come in several sizes and colours.

*Task 2: limit the first milestone.* The pilot will implement search and product details for real. The remaining parts get stubs, which is an acceptable shape for a pilot.

*Task 3: turn off what doesn't exist.* For any system the garden centre doesn't operate, set the matching configuration flag to switch it off. Doing so removes that system's tools and the related lines of the prompt.

*Task 4: give the agent its identity.* Three values need a decision from the marketing lead: the brand name, the assistant name, and the voice the assistant speaks in. The developer then sets them in the fork.